# Code review: a CI step that treats every MCP tunnel setup failure alike

This step was proposed for a Helm install of a Claude Enterprise MCP tunnel named `mcp-tunnel`:

```bash
log=$(kubectl -n mcp-tunnel logs job/mcp-tunnel-setup)
case "$log" in
  *"init failed"*) echo "Get a new setup token and rerun setup" ;;
esac
```

**Requested change: print the cause and drop the blanket advice.** `init failed` appears on every setup failure, and a new token repairs only some of them.

The advice is right for `it has no credential`. It is right for a 401 once you know that no forward proxy is removing `anthropic-beta`, because the setup token is then either no longer valid or a different credential, such as a connect token or a Developer API key.

For 404 `Tunnel not found`, a comparison comes first. If the configured tunnel ID differs from the tunnel's page in claude.ai, correct the ID. If the two match, the setup token belongs to another tunnel and a new one is needed.

The advice is wrong here:

- **503:** Keep the same token and run setup later.
- **400 with `maximum of 2 non-archived certificates`:** Make room for the new certificate authority (CA).
- **400 for an archived tunnel:** Archiving can't be undone, so set up a new tunnel.
- **400 for a disabled or revoked customer-managed encryption key:** Have the key turned on again.
- **400 for the organization's configuration:** Contact the Anthropic account team.
- **`Each tunnel has its own domain`:** Check the ID and the domain against the tunnel's page and fix whichever is wrong. When both agree, setup stored a wrong value, and that stored domain or ID must be corrected.